"If we move to a different model, does this stop being experimental?" asks the developer of a secondhand bookshop's buying assistant. The assistant runs on `claude-sonnet-5` on the shop's own machine and keeps notes between sessions on which titles sell. The team is considering `claude-opus-5-5`.

The answer is no. Those notes are held in a memory store, a set of files that the worker of a Claude Managed Agents self-hosted sandbox downloads and syncs. Memory stores in self-hosted sandboxes are available on the Claude API through the Managed Agents API, and they are in beta on every model. Both `claude-sonnet-5` and `claude-opus-5-5` are supported, and both carry that same beta status. The shop can choose its model on other grounds and should keep sending the beta header `managed-agents-2026-04-01` either way.